`ic-memo` is a skill in the Private Equity plugin for Claude, and "IC" in its name stands for investment committee. It drafts a structured investment committee memo for private equity (PE) deal approval. To do so, the skill synthesizes due diligence findings, financial analysis, and deal terms into what the listing calls a "professional IC-ready document."